**One switch to stop Claude Desktop running WorktreeCreate on all our SSH hosts?**

Yes. Add `EnterWorktree` to `disabledBuiltinTools` in Claude Desktop's configuration, and the hook is off for every host.

The hook in question is the remote host's `WorktreeCreate` hook. From Claude Desktop 18.57950.1, on a Linux host, it runs by default when someone starts an SSH remote session with **Worktree** turned on, and it creates the folder the session works in. Be aware that the same setting also turns off the host's `WorktreeRemove` hook, the one that can delete that folder when a user deletes the session.